Picture an agent built with Claude Managed Agents that should answer questions by searching an internal knowledge base. The obstacle is that the knowledge base's Model Context Protocol (MCP) server is private and has no public endpoint. Claude needs a route to that server, and an MCP tunnel provides one. For this agent, the team would request access to the research preview of MCP tunnels on Claude Platform. Members working in claude.ai would use a tunnel set up for Claude Enterprise instead.